**Where agent names live in the Claude Agent SDK**

A developer porting a Python agent from the OpenAI Agents SDK can drop the agent's name, because the Claude Agent SDK treats the agent's settings as a configuration value and not as an entity with a name of its own. That is why `ClaudeAgentOptions` needs no counterpart to `Agent(name=...)`. When a subagent has to be named, the place for that name is `AgentDefinition`.